**`web_search` under `auto`: two Super Bowl questions**

The simulated `web_search` tool in the Claude Cookbook "Tool choice" notebook (published May 15, 2024) was offered to Claude Haiku 5.5 with the Claude API setting `tool_choice={"type": "auto"}`, which leaves tool calls to the model, along with a detailed system prompt. Asked "Who won the most recent Super Bowl?", the model requested the tool with the input `{'topic': 'Super Bowl LX winner February 2026'}`. Asked "Who won the superbowl in 2022?", it made no tool call and replied from its own knowledge that the Los Angeles Rams won.